Whether a group member is a service account is established only after its removal succeeds. For that reason, when a removal request fails, the Claude Compliance API writes every entry of `member_ids` as a user ID rather than a `svac_...` service account ID. The failed request may also have been partly carried out, with some of the requested members already removed from the group in `group_id`. In the feed at `GET /v1/compliance/activities`, this event has the type `group_member_removal_failed`.